# How to track changes to Claude Code managed configuration

Two mechanisms record configuration changes in Claude Code, and each covers a different kind of change.

**1. Use audit logs for server-managed settings.** Server-managed settings are the policy that Owners of Claude for Teams and Claude for Enterprise organizations set in the claude.ai console and that Claude Code fetches from Anthropic's servers. Changes to them produce audit log events, which you can obtain through the compliance API or through audit log export. Ask your Anthropic account team for access.

**2. Read each event for these details:**

- the type of action performed
- the account and the device that performed it
- references to the previous value and the new value

**3. Add `ConfigChange` hooks for local files.** A `ConfigChange` hook can log edits to settings files on the machine, and that includes `managed-settings.json`.

**4. Account for the limits of the hooks.** Claude Code does not run `ConfigChange` hooks when server-managed settings arrive or refresh. It also doesn't run them when an MDM (mobile device management) profile or a registry policy changes. In addition, a hook cannot block a `policy_settings` change. A team that relies on these hooks alone will therefore see nothing when an Owner edits the policy in the console, which is the change that audit events cover.

**5. Treat configuration history as sensitive.** Earlier versions of a server-managed configuration keep any secret they contained, even after you remove it from the current one. Rotate the secret as well as deleting it.